Setting tasks aside for the final re-run is a choice made with the decision rules of a measured latency search, which weighs many latency changes to a Claude API workload on an eval. It is done only if the set-aside tasks and the remaining tasks are each numerous enough for the chosen percentile. If either set would be too small, the final re-run is a fresh pass over the same tasks, and the report says so.